**Q: We keep everything in git. Can Claude Managed Agents configs live there too, and where do I get the IDs afterwards?**

They can. Agents (model, tools, skills, system prompt) and environments (the sandbox config) are version-controlled definitions. Write them as files and sync them with the `ant apply` CLI command, using `ant` 2.18.0 or newer:

```sh
ant apply --dry-run -v agents/<name>.md environments/<name>.yaml
ant apply agents/<name>.md environments/<name>.yaml
```

The first command prints the plan and changes nothing. The second asks, then creates the resources; run it again after an edit to update them.

The resulting IDs land in `claude-lock.json`. Keep that file beside the definitions and commit both, because without it the next `ant apply` creates duplicates.